Property managers use a tenant-messaging product whose admin console is written in C# against the `IChatClient` interface. Its delivery worker, written in Go, must abandon a Claude request when the caller gives up waiting. The developer is looking for official clients that fit both styles.

For the console, Anthropic's C# SDK is the `Anthropic` package on NuGet, latest version `13.25.0`. It targets .NET Standard 2.0+ and comes with `IChatClient` integration, which matches the interface the console already uses.

For the worker, Anthropic's Go SDK is `github.com/anthropics/anthropic-sdk-go/v2`, latest version `2.27.0`. It uses context-based cancellation, so an abandoned request is cancelled through its Go context, and it is configured with functional options. The `/v2` suffix is part of the package path.